**`linked_organization_spend_limit_reached` means they hit a spend limit, doesn't it?** *Going by the name, I told the customer to raise their cap.*

The name suggests more than the response tells you. On a Linked billing request (beta), where the Claude API charges a customer's organization, this 402 can also come back when nothing on the billed organization's account can pay for the request. The response doesn't reveal whether missing credit or a spend limit was the cause, so raising the cap may not fix it. Have the customer look at both their limits and their credit, keeping in mind that some promotional credits can't pay for these requests.